**Iterating on an AI policy from Claude**

An AI policy generated by Claude is a comprehensive foundation, and the user is the one who knows the organization's unique risks. After reviewing the draft, the user asks Claude to strengthen specific sections. Example requests are "Add more detail about volunteer use of AI tools," "Expand the section on handling images of minors" and "Include specific language about our advocacy work and AI-generated content."